Making a public web page ready for AI agents calls for a plan of what to build on that particular page. One plugin in the Claude marketplace is aimed at this job: it takes a single public HTTPS page, reviews it, and produces a detailed, actionable build plan. The marketplace listing claims that the plan rests on the page's own content instead of general advice. That plugin is named WebMCP Evaluator.